# Questions from a finance team about Claude for Government Analytics API figures

*The Analytics API is a read-only beta API that returns a Claude for Government organization's token usage and estimated cost.*

**Can we book `amount` as what we owe?**
No. It is an estimate rather than your invoice. The value is a string in US cents, so `"288.678000"` is about $2.89, and `list_amount` equals it.

**Why is the most recent hour missing?**
Figures trail by one to two hours and stop at `data_refreshed_at`. A query at 15:30 UTC reaches 14:00. A row with an `ending_at` later than `data_refreshed_at` covers just part of its period and needs a later read. If `data_refreshed_at` is `null`, nothing in the range is available yet.

**Why did an hour's numbers go up on a second read?**
A request to Claude is counted once it ends, and it lands in the hour when it began.

**Is `requests` the number of successful answers?**
It is the number of requests that reached Claude, and it includes those that were canceled or ended in an error. The `web_search_requests` field under `server_tool_use` is `0`.

**Which part of the Analytics page should agree with the API?**
The **Breakdown** tab agrees, for the same UTC days. Other totals on the page show Anthropic-managed and self-managed tiers one kind at a time, while the API combines them. They also exclude prompt-cache reads and writes from input tokens, as `uncached_input_tokens` does, follow the browser's time zone, and include the latest usage.

**Why does the Credit burndown CSV show a different spend?**
The **Credit burndown** chart and its CSV file total all organizations on the same billing account, except deactivated ones.